After asking the Claude API on Amazon Bedrock to delete a Managed Agents session, an application learns that the session was permanently removed from the response body. The beta Delete Session (Amazon Bedrock) endpoint, `DELETE /anthropic/v1/sessions/{session_id}`, answers with a confirmation object that names the deleted session. The type name of that confirmation object is `BetaManagedAgentsDeletedSession`.